Users who see an empty history in Claude Desktop after a move to the Enterprise Admin Console may have been given Microsoft Foundry, Claude Platform on AWS, or Claude Models on Google Cloud (Anthropic managed) as their inference provider. For these three, the app copies no earlier work until an admin enables the copying. Every other provider has it enabled from the start. The setting behind this difference is automatic import, and its default is determined by the provider that the console assigns.